Appearing in the `api_keys` list of the Claude Compliance API's effective organization settings response (`GET /v1/compliance/organizations/{organization_id}/settings`) does not mean that a key works. Deactivated keys remain visible for audits although they cannot authenticate requests, and they show `is_active` as false. A key with no expiry has null in `expires_at`. A key made by automation, or by a user whose account is gone, has null in `created_by_id`.